**Replaying a saved workflow with new values**

One recorded demonstration can serve later requests that carry different details. The playback service combines three inputs in a prompt: the context block explaining the demonstration, every annotated screenshot, and the specific values in the new request. Anthropic, writing about the Claude 4.6 family and Opus 4.7, says Claude then sees where to click and what sequence to follow, adjusting amounts and descriptions. When a workflow runs to too many input tokens for this, the advice is to consider compacting it first. Anthropic's May 13, 2026 computer use best-practices article illustrates the approach with an invented workflow named "Submit Expense Report".